**Must everything be wrapped in `toFile` before uploading?**

*A teammate insists the Anthropic TypeScript SDK only takes `toFile()` output. I have a web `File` in one place and a `fetch` result in another.*

Both can be passed as they are. `client.files.upload()` accepts a `File` instance or a `Response` from the built-in `fetch` in its `file` parameter:

```typescript
import Anthropic from "@anthropic-ai/sdk";

const client = new Anthropic();

await client.files.upload({
  file: new File(["my bytes"], "file.txt", { type: "text/plain" })
});

await client.files.upload({
  file: await fetch("https://somesite/file")
});
```

In each case the SDK sends the content type that the object already has. An upload with no type is sent as `application/octet-stream`. When you want to choose the type yourself, set `type` in `new File()` or in `toFile()`.